**Q: During a routine rotation of the agent identity key on self-hosted Claude Managed Agents, when is it safe to unpublish the old public key?**

Once the tokens signed with it have expired. A planned change runs in this order:

1. Publish the new key.
2. Wait until every receiver has it. Receivers are the MCP servers and gateways that check your agents' tokens.
3. Let your servers start signing with the new key.
4. Keep the old key published until its tokens expire. The `published_key_files` setting is the one to look at for this.

This overlap is for planned changes only. After a leak, you publish a key set with nothing but a new key right away and keep the leaked one out of `published_key_files`.